A new hire can't install the team's Claude Code plugin, while a longtime colleague who installed it earlier finds that it no longer loads. The two see different text for the same problem: the plugin's marketplace entry has a source path that doesn't stay inside the marketplace directory.

For the new hire, `claude plugin install` prints a refusal that begins:

```text
Cannot install my-plugin@my-marketplace: its marketplace entry path does not stay inside the marketplace directory
```

For the colleague, whose installed plugin fails the same check, `claude plugin list` shows it as `failed to load` with:

```text
Plugin source path refused: ./my-plugin does not stay inside its marketplace directory. Check that the marketplace entry has a plain relative path.
```

The marketplace's maintainer should write the entry's `source` as a plain relative path with forward slashes.